Priya, a freelance front-end developer, opens her new meeting tool in an ordinary browser tab to check the layout, and the page fails before anything is drawn. The same page loads properly when Zoom opens it.

The zoom-apps-sdk skill, in the partner-built Zoom plugin of the anthropics/knowledge-work-plugins repository, lists this among its gotchas. The Zoom Apps SDK, the JavaScript library for web apps running in Zoom's embedded browser, only works inside Zoom. Its initialization call, `zoomSdk.config()`, throws when the page runs outside the Zoom client. The skill says to always wrap the call in try/catch and provide a browser fallback:

```javascript
try { await zoomSdk.config({...}); } catch { showBrowserPreview(); }
```

With that wrapper in place, the error in Priya's plain tab is caught and `showBrowserPreview()` runs, while inside Zoom the SDK initializes.